# Porting inventory: from the first-party Claude API to Claude Platform on AWS

Before porting an application to Claude Platform on AWS, sort its code into what must be edited and what can stay.

## Edit

1. **Base URL.** The hostname becomes `aws-external-anthropic.{region}.api.aws`.
2. **Authentication.** AWS provides it, through SigV4 signing or an API key.
3. **Workspace header.** Inference and resource requests carry `anthropic-workspace-id`.

The API endpoints themselves are the ones the application already calls.

## Keep

- **Model strings.** An ID such as `claude-sonnet-5-6` stays as written. It is not converted to an ARN and gains no `anthropic.` prefix.
- **Beta opt-ins.** The standard `anthropic-beta` header works as before.
- **Agent Skills.** Pre-built and custom Skills use the same `container.skills` parameter. The pre-built PowerPoint, Excel, Word and PDF Skills need no extra setup.
- **Thinking settings.** Adaptive thinking and the effort parameter take the same parameters, as does extended thinking on the models that support it.
- **Prompt caching.** Tools, system prompts and message history can still be cached to cut latency and cost. The 5-minute TTL, the 1-hour TTL and automatic caching are all offered.
- **Other features.** All tool use capabilities, the code execution tool (in Anthropic's managed sandbox), SSE streaming, batch processing and the Files API are available.

## Verify

Parity with the Claude API is full except for the platform's listed feature limitations, so compare the application's features with that list. Anthropic operates both platforms, which is why most new features arrive without a separate integration step.